**Q: I thought Claude subscriptions and the Claude API had nothing to do with each other. Does Ultra give me anything toward API usage?**

It does. The Claude Ultra plan includes monthly credits for the Claude API as one of its key benefits. Monthly API credits are offered with Max, Ultra, and Team plans, so Ultra isn't the only plan that has them. If you subscribe to Ultra as an individual and also build with the Claude API, those credits come as part of your plan each month. They sit alongside Ultra's other benefits, which include 10 times the Pro plan's usage every week, access to Claude Code, and priority access to new models, features, and products.